In a chat window, an engineer at a wedding-planning platform asks the Owner to paste "all four values" needed to link a vendor-booking MCP server to claude.ai. He also mentions a second cluster planned for next month.

For an MCP tunnel in Claude Enterprise, the values travel two ways. The Owner gives the engineer the Tunnel ID (it starts with `tnl_`) and the domain. The tokens go through the organization's secrets manager: the connect token, which a tunnel client connects with, and the setup token, which can add or revoke a certificate authority on the tunnel and isn't needed with your own certificates.

The second cluster needs no new tunnel. For another install of an existing tunnel, the Owner opens that tunnel's page in claude.ai in place of clicking **Create tunnel**, and creates a new connect token named for that install.